**Does a Claude Managed Agents sandbox need open networking to work with MongoDB Atlas?**

*My instinct was to let the sandbox connect straight to the cluster. How does the fraud-review cookbook configure this?*

The Claude Cookbook fraud-review example doesn't connect the sandbox to the cluster. It creates a cloud environment with limited networking, using this Python SDK call under `client.beta`:

```python
environment = client.beta.environments.create(
    name="fraud-review-env",
    config={"type": "cloud", "networking": {"type": "limited"}},
)
```

With this setup the agent reaches MongoDB only through the host-side round-trip. That term describes the custom-tool flow: the agent calls a custom tool, your application runs the `pymongo` work in its own process, and it sends the result back to the session. The database credential stays with your application and never enters the agent's context or its sandbox.